Over a three-day hackathon, a coding-bootcamp platform saw Claude traffic spike, and an engineer wants a minute-by-minute replay. His first instinct comes from the legacy Usage and Cost API, which took any date range and paged forward bucket by bucket.

The Usage and Cost Analytics API (beta) caps each request. A span can be at most 31 days, and only 24 hours when `time_bucket_width` is `1m`. Three days at minute resolution therefore means three requests, shown here with the Python SDK:

```python
import anthropic

client = anthropic.Anthropic()

for day in (11, 12, 13):
    rows = client.beta.organization.analytics.usage.list(
        starting_at=f"2026-09-{day}T00:00:00Z",
        ending_at=f"2026-09-{day + 1}T00:00:00Z",
        time_bucket_width="1m",
        limit=1000,
    )
    for row in rows:
        print(f"{row.starting_at}: {row.usage.total_tokens}")
```

`ending_at` cannot be skipped here, since it is required whenever a bucket width is set. `starting_at` has two limits of its own: on or after January 1, 2026, and within the last 456 days.